**Trying Amazon Bedrock from a workstation**

On a workstation, `AWS_ACCESS_KEY_ID` or `AWS_PROFILE` can supply the credential that a self-hosted Claude Managed Agents server uses to sign requests to Amazon Bedrock. The credential can also be a pod identity or a task role, because the server relies on the AWS SDK's default credential chain and uses what that chain finds on the host. To turn this on, the settings file names a region, such as `region: us-east-1`, and `provider: bedrock`, both nested under `inference:`.